An intern's prototype scripts and a team's production resources can sit in different workspaces of one Google Cloud project, and on Claude Models on Google Cloud (Anthropic managed) the workspace split still won't limit who reads, uses, or manages either set. Workspaces there only keep resources apart. Blocking the intern's access requires keeping the production resources in a separate Google Cloud project. That second project comes with an Anthropic organization of its own, so plan to run the account setup again, starting from step 2 (enabling the services).